**Q: I'm new to working mouse-free in Claude Design. How do I open the panel where colors and fonts are set, and where does my focus end up?**

That's the properties panel. Cmd+\ on a Mac, or Ctrl+\ on Windows, opens it and places keyboard focus inside. The same shortcut closes it, and focus then goes to the "Properties" button in the top bar.

Pop-ups in the panel, such as those for color and font, take focus as soon as they open. Press Escape to close one.

When you pick a text color, the color picker also reports whether its contrast against the background is good or poor.